**I've filled in the agent egress allowlist for Claude Desktop on 3P. That takes care of the firewall, right?**

It doesn't. In Claude Desktop on third-party (3P), allowing hosts on your organization's firewall differs from the agent egress allowlist, so treat the firewall as its own job. It has five groups of hosts to review: always required, inference provider, optional features, updates inside the virtual machine, and the group for updates, telemetry, and services.

Drawings in conversations show an app setting and the firewall working as two checks. In Claude Desktop 20.3155.0 or later, a drawing in a task or chat can load from a site such as `unpkg.com` only if an `allowedEgressHosts` entry that isn't an object allows it, and your perimeter firewall must allow the site too. With `disableNonessentialServices` set to `true`, drawings reach no site.